`issuer` is a URL returned in the `auth` object when you create a `wag` credential for workload authorization grants in Claude Managed Agents (a by-request Claude API beta):

```json
{
  "type": "wag",
  "mcp_server_url": "https://mcp.example.com/mcp",
  "aud_tenant": null,
  "scope": "tickets:read",
  "issuer": "https://identity.anthropic.com/issuers/iss_abcdefghijklmnopqrstuv"
}
```

It identifies your organization in every grant, the short-lived JWT that Anthropic signs when an agent needs an access token. All of your `wag` credentials share the same issuer. The URL doesn't open in a browser.